The Max/Ultra link for monthly API credits ends when a user who claimed those credits on a Claude Max or Ultra plan upgrades to a Claude Team plan. After that, claiming the team's credits falls to a Team Owner or Primary Owner, who can do so once the Team plan has been active for seven days.